A runtime crash reading `ReferenceError: __dirname is not defined` can stop a TypeScript program that loads a local file, such as an image, for a Claude API request. It happens when the `.ts` file is an ES module and builds its path with `path.join(__dirname, ...)`. ES modules define neither `__dirname` nor its companion `__filename`.

```typescript
// Fails in ESM
fs.readFileSync(path.join(__dirname, "sample.png"));

// Works, relative to the current working directory
fs.readFileSync("./sample.png");
```